The `cocounsel-legal:deep-research` skill in the CoCounsel Legal plugin tells Claude to present a Westlaw Deep Research report verbatim. The report arrives in the `answer_text` field, and Claude is to paste its contents into the response "with no edits, additions, removals, or restructuring." The skill's stated reason is that the payload contains markdown, HTML anchors, inline anchor citations, blockquoted source excerpts and horizontal rules, and that every element is intentional and must remain.